Steerability, in the Claude Academy course "AI capabilities and limitations", is how much control instructions really give over a large language model. Short, concrete, verifiable requests such as "respond as a table" or "under 100 words" work reliably. Steering starts to slip with long reasoning chains, abstract requests and demands for native precision. The course names reasoning drift and letter-over-spirit as steerability failures, and it helps learners rewrite a wobbly instruction into one the model can follow.